An Organization Admin in the Claude Console gets the setup file and connects the bucket for customer-owned storage on Google Cloud Storage under Enterprise Frontier Safeguards (EFS), which is in beta. On Claude Models on Google Cloud (Anthropic managed), this is a person with `roles/claude.admin` on the Google Cloud project whose organization will use the bucket. The organization also needs access to EFS. On Claude Platform, that access shows on the Programs page, where EFS has a **Configure** button.